**Can I hand every employee a preconfigured project in Claude Desktop on 3P, and will my later edits reach them?**

Yes to the first, partly to the second. The managed-configuration key `managedProjects` ("Managed projects", an array of objects, since version 20.10192.0) defines ready-made projects. Each user gets their own copy, and Claude receives a project's instructions in every task in it.

Users are free to change, archive, or delete their copy. Edits that you make later reach only the copies that users haven't changed, so someone who modified theirs won't get your update. Removing a project from `managedProjects` doesn't take it back either, because users keep their copy.